The `fast-mode-2026-02-01` beta header isn't required for fast mode on Claude Fable 5.2. On the Claude API, a Messages API request to `claude-fable-5-2` uses fast mode through the `speed: "fast"` setting, without that header. Code carried over from Claude Opus 5.5 may still send it, and on the Claude API those requests keep working.